Backing up a self-hosted Claude Managed Agents database yields two items that a later restore depends on: an encrypted backup file and a backup key that unlocks it. At restore time the decrypted content is piped straight into `pg_restore`. The commands call the file `cma_server-<old-version>.dump.age` and the key `cma-backup.agekey`, both to be swapped for actual paths. The tool that does the decryption is `age`, version 1.4.0 or later:

```bash
age -d -i cma-backup.agekey cma_server-<old-version>.dump.age
```